The bid comparison page produced by Claude for Manufacturing's supplier-quote-request skill has five parts, in this order:

1. The provisional recommendation: the bid, the reason, the main tradeoff and every requirement still open before an award.
2. The next step, as a question.
3. The comparison table per quantity break, with its Readiness column.
4. Draft supplier emails, not sent.
5. Detail that is collapsible but never removed: the per-prerequisite readiness evidence, the figures block and calculations, the bid records summary and the sources.